# Decision guide: which Claude Agent SDK feature extends the AskUserQuestion previews demo

Anthropic's AskUserQuestion HTML previews demo is a TypeScript branding assistant that handles one prompt-to-plan flow. A prompt goes in, Claude asks clarifying questions with the `AskUserQuestion` tool, a final plan appears and the run ends. The server's `canUseTool` callback intercepts each question and waits until the browser supplies an answer. Four common needs go beyond this, and each has a different solution.

**The user wants to keep talking after the plan.** Requests such as "show me that with a serif instead" call for the SDK's streaming input. Only the way prompts are fed in changes. The `canUseTool` handler needs no edits.

**One question should accept several choices.** Stay with `AskUserQuestion`, which supports `multiSelect: true` on a per-question basis. The missing piece is in the demo, which returns a single label for each pick. Make its `pick()` function accumulate labels, add a "Done" button, and join the labels with `", "` in the answer value.

**The answer is not a label at all.** A slider, a color picker or a form with several fields needs a custom tool, defined with an input schema that matches what the interface collects. The transport logic carries over unchanged: the server waits on a promise and the browser resolves it.

**The user may not be looking at the tab.** When the branding flow runs asynchronously, add a `PermissionRequest` hook. Have it send a Slack message, a push notification or an email whenever `canUseTool` is about to block.